**Finance flagged our former file storage as unused. Can it go?**

*Last month we repointed the Files API on our self-hosted Claude Managed Agents server to new storage, and I figured everything lives there now.*

Hold on to it. A file stays in the first store that held it, so anything stored before the switch is still sitting in the earlier bucket or directory. The file store is where the Files API, a preview feature on self-hosted servers, keeps each file's contents, and a database backup doesn't include those contents. Your server can still read an earlier bucket as long as it has access to it. Files in an earlier directory return a `500` error until you change back, which is possible only if you kept the directory.